**How do I trace a flagged message back to its Managed Agents session? Some reads give me a 404.**

The Safety Case lists messages that came from sessions on Anthropic's Claude Managed Agents service.

**Answer:** On Claude Platform, start with the normal message read in the Safety Cases API (beta, part of the Compliance API). When it succeeds, take the session's ID from `details.content`, reading it the same way as from a Transcript file, which is the file Anthropic writes for a message to a workspace's Case bucket.

The 404 is a known outcome: flagged messages from some of these sessions return that error. When it happens, open the Transcript file in the workspace's Case bucket and find the session's ID there.